The Usage and Cost Analytics API reports aggregate usage and cost on the Claude Platform. To price a single task directly, take five counts from each response's `usage`, apply each one's own rate, and sum over the task's requests: uncached input, 5-minute cache writes (1.25x input), 1-hour cache writes (2x input), cache reads, and output. Two cases change the rates. If `usage.speed` is `"fast"`, fast mode rates apply. On Claude Haiku 5.5, rates follow each request's prompt length, and that length includes cache reads and writes.